**Can I give Claude a file path for a screenshot?**

*I have chart.png next to my .NET console app. I was hoping to set something like a path property on the image block and be done.*

For a local image sent inline, you pass the file's contents. With the Claude API C# SDK, read the bytes, encode them as a base64 string, and put that string in a `Base64ImageSource` together with the media type:

```csharp
using System;
using System.IO;
using Anthropic.Models.Messages;

string imageData = Convert.ToBase64String(File.ReadAllBytes("chart.png"));

var image = new ImageBlockParam
{
    Source = new Base64ImageSource { Data = imageData, MediaType = MediaType.ImagePng },
};
```

`Data` holds the encoded string, and `MediaType.ImagePng` marks it as a PNG. The resulting `ImageBlockParam` goes into the `new List<ContentBlockParam> { ... }` that you assign to the user message's `Content`.